**Q: Anrok plugin for Claude: which tools deal with transactions?**

Four tools in the Anrok plugin, which is listed in the Claude marketplace, handle transactions:

- create_or_update_transaction
- get_transaction
- get_transaction_summary
- estimate_transaction_tax

Creating and updating share the single tool create_or_update_transaction. The two tools beginning with get are for reading, one named for a transaction and one for a transaction summary, while estimate_transaction_tax is named for estimating tax on a transaction. The plugin's listing includes transactions among the Anrok data Claude can read, and creating a transaction among the actions it can take.